**Questions from a consumer clinic about `/legal-clinic:client-intake`**

The client-intake skill belongs to the legal-clinic plugin in Anthropic's anthropics/claude-for-legal repository. These answers are written for a law school clinic that handles debt and consumer disputes.

*What problem is the skill meant to address?*
The skill calls intake one of the biggest bottlenecks in clinics. By its illustration, a student might interview for 45 minutes, write up for another hour and spend more time spotting the issues while the waitlist lengthens. It takes on structuring the conversation, producing the write-up, cross-area issue spotting and conflict flagging, so the student's time goes "to analysis, not transcription."

*What does it ask a consumer client if the clinic has supplied no template?*
The default consumer list has five items. It identifies the type of debt or dispute. It asks who is contacting the client and how, because of the relevance to the FDCPA (Fair Debt Collection Practices Act). It gathers documentation, including contracts, statements and collection letters. It establishes whether anything has been filed against the client. It ends on timeline urgency: answer deadlines, garnishment and judgment.

*What happens when the supervisor has not written a practice-area guide?*
A practice-area guide is a supervisor's file of intake questions, red flags and good-fit criteria. Without one, the skill tells Claude to proceed with the generic intake and to say so at the end of the summary. The note also points out that the supervisor can tailor the questions for the clinic type with this command:

```
/legal-clinic:build-guide
```

*Will the summary say whether to accept the client?*
No. The skill does not decide case acceptance, which stays with the student's analysis and the professor's judgment.